`message_start` opens, and `message_stop` closes, a Claude Messages API stream with summarized thinking. A shortened example response from `claude-opus-5-6`, requested with `thinking={"type": "adaptive", "display": "summarized"}`, runs in this order:

1. `message_start`
2. `content_block_start`, type `thinking`, index 0
3. `thinking_delta`
4. `signature_delta`
5. `content_block_stop`
6. `content_block_start`, type `text`, index 1
7. `text_delta`
8. `content_block_stop`
9. `message_delta` with `stop_reason` `end_turn`
10. `message_stop`

The three delta types arrive inside `content_block_delta` events. With adaptive thinking, the thinking block appears only when Claude thinks.